**Q: Since we rolled back our self-hosted Claude Managed Agents upgrade, disk usage keeps creeping up. Nothing about our workload changed. What's going on?**

A likely cause is that idle cleanup is still off. Idle cleanup is the feature that deletes a session's `/workspace` files after the session has been idle for a set time. Every rollback includes turning it off: `dispatcher.retentionDays` goes to `0` on Kubernetes, and `CMA_SANDBOX_WORKSPACE_KEEP=0` is set on Docker Compose.

While cleanup is off, idle sessions keep their files, so watch your disk space throughout that period. Don't re-enable it just to free space if you run 0.17.x or earlier, or if your usual idle limit hasn't yet passed since a database restore.